For a path such as `utils/helpers.py`, the saved copy is named with a UUID followed by `-helpers.py`, since only the base name goes into it. The copy lands in a backup directory, which should not be one that Claude can edit. A path that doesn't exist produces no copy, and the return value is `None`.

```python
backup_name = f"{uuid.uuid4()}-{os.path.basename(file_path)}"
if os.path.exists(file_path):
    return shutil.copy(file_path, os.path.join(backup_dir, backup_name))
return None
```

These lines come from `backup_file(file_path, backup_dir)`, a sample Python helper to call before an edit by the Claude API's text editor tool, `str_replace_based_edit_tool`.